**`hooks` and `statusLine` in the Enterprise Admin Console JSON**

`hooks` and `statusLine` are two settings that an admin can enter in the JSON on the **Claude Code** page of the Enterprise Admin Console. Both run commands on the developer's computer. Claude Code in the terminal applies them as managed settings and doesn't ask the developer first, provided the computer accepts the organization's commands. The two settings require Claude Code 2.1.336 or later. An earlier version ignores them and still uses the organization's connection.